**If I take artifact creation away from a group, can they still use the ones other people send them?**

Yes. On a Claude Enterprise plan, a custom role is a set of permissions that controls which features members set to the "Custom" role can use, and Artifacts is one of its capabilities. A member who has it can create and publish artifacts from Claude Code and Cowork and share them within the organization.

Without the Artifacts capability, a member can still open an artifact shared with them, leave comments on it, and change its data, up to Contributor access. What they lose is authorship and distribution: they can't create, edit, publish, or share artifacts.